**Our Claude project tag used to take free text and now only accepts listed values. Would that be under the "values updated" event in the Compliance API?**

It falls under `claude_project_tag_key_updated` instead. For a tag key on Claude projects (a cost code, for example), `GET /v1/compliance/activities` records that type when:

- The key is switched between accepting any value and accepting only values from its list, which is your case.
- The key is archived or made active again.
- Its setting for asking for a value on new projects changes.
- Its setting for allowing or requiring the key on chats and sessions changes.

`claude_project_tag_key_values_updated` concerns the list's contents: values added, put back or archived.